**Structuring a `search_result`: `source`, `title`, `content`**

Three fields shape how useful a Claude API `search_result` block is as citable material. `source` should be a clear, permanent URL. `title` should describe the result. `content` should divide long material into logical text blocks, which gives Claude finer citation boundaries, since a citation covers whole blocks.

```json
{
  "type": "search_result",
  "source": "https://docs.company.com/api-guide",
  "title": "API Documentation",
  "content": [
    { "type": "text", "text": "Authentication: All API requests require an API key." },
    { "type": "text", "text": "Error Handling: The API returns standard HTTP status codes." }
  ],
  "citations": { "enabled": true }
}
```